Financial services rulemaking cycles and cross-border AI regulation are two active regulatory environments where a daily feed check may be warranted in place of the weekly default. Either schedule has to be set in the deploying team's workflow engine, because the template includes no scheduling of its own. The template in question is Reg Monitor (`reg-monitor`), the Managed Agent cookbook for regulatory digests that Anthropic publishes in its claude-for-legal GitHub repository.